A release engineer built a custom classifier that lists `labels` among its `tools`, then made an approval rule depend on its answer. Pull requests in a folder with its own policy file now show **Cannot evaluate: classifier outside advisory** on their check.

Claude Approvals restricts where some custom classifiers may appear. A classifier whose `tools` list `reviewers` or `labels`, or that has an input with no `merge`, goes only under `advisory`. That rule key lists classifiers to run without making a rule depend on their answers. If a rule reads such a classifier's result, the check on pull requests under a directory's policy file can show that title.

The fix is in `.claude/approvals.yml`: she removes the classifier from the rule that reads its result, then lists it under `advisory` in an enforced rule that has no `if`.